Turning documents into embeddings (vectors that represent text) for a Claude retrieval agent starts with an object connected to an embedding model. In Python, the March 14, 2024 Claude Cookbook tutorial "Claude RAG agents with LangChain v1" selects Voyage AI's `voyage-2` model and authenticates with the key stored in `VOYAGE_API_KEY`. Both values go to LangChain's `VoyageEmbeddings` class from the `langchain-community` package, pinned at 0.0.27:

```python
VOYAGE_API_KEY = "<YOUR_VOYAGE_API_KEY>"

from langchain_community.embeddings import VoyageEmbeddings
embed = VoyageEmbeddings(voyage_api_key=VOYAGE_API_KEY, model="voyage-2")
```